**Interactive sign-in: setting up AWS sign-in in Claude Desktop on 3P**

**Interactive sign-in** is the **Credential kind** that selects AWS sign-in, through IAM Identity Center, for Claude Platform on AWS in Claude Desktop on 3P. With the permission set already assigned:

1. Open **Developer > Configure Third-Party Inference…**.
2. Under **Connection**, set **Inference provider** to **Claude Platform on AWS** and **Credential kind** to **Interactive sign-in**.
3. Fill in the connection fields and add at least one model under **Models**.
4. Click **Test connection** and sign in when the browser opens.
5. Click **Apply Changes** and **Save & Restart**. If asked to sign in again, click **Sign in with AWS**.